**Q: The agent produced a CSV in `/workspace`. How does my backend get hold of it? (Self-hosted Claude Managed Agents on Docker Compose.)**

A: Your backend can't read `/workspace` through an API, because no API serves the sandbox's working directory. On Docker Compose and Kubernetes, the agent can send the file out itself, either by uploading it or by running `git push`. You can also use the Files API to download the session's outputs.

The inbound direction has matching options on those two deployments. Attach Git repositories to the session to bring files in, or use the Files API to attach files to the session.